A developer who does Duende development in Claude Code and wants skills and agents made for that work can find them bundled in a single plugin. The Claude plugin marketplace on claude.com carries it, describing its contents as "Duende development skills and agents for Claude Code." The plugin is titled Duende Agent Skills, and its marketplace address ends in `duende-skills`.